**Q: The sample agent I saw used Opus. Are Sonnet and Haiku allowed in Claude Managed Agents too?**

Both families are supported in the Managed Agents beta. The four Sonnet IDs are `claude-sonnet-5-6`, `claude-sonnet-5-5`, `claude-sonnet-5` and `claude-sonnet-4-6`. The two Haiku IDs are `claude-haiku-5-5` and `claude-haiku-4-5-20251001`, the second with a date suffix. You choose the model when you create the agent, the resource that holds the model, system prompt and tools. In Python:

```python
from anthropic import Anthropic

client = Anthropic()

agent = client.beta.agents.create(
    name="Docs Helper",
    model="claude-sonnet-5-6",
    system="You help write clear documentation.",
    tools=[
        {
            "type": "agent_toolset_20260401",
            "configs": [
                {"name": "web_search", "enabled": False},
                {"name": "web_fetch", "enabled": False},
            ],
        },
    ],
)
```